An engineer at a pet supply store wants her shopping assistant to keep what it has saved about a customer in the company's own lasting storage, and to use the team's own skill files.

She is using `shopping_agent_sdk` from Anthropic's `anthropics/commerce-agents` repository. Its `make_options` function takes, besides `backend`, the arguments `config`, `session_id`, `user_id`, `max_turns` and `skills_dir`. The last one answers her second need: it points to a project's own skills directory in place of `../skills`. Memory takes a different route. The toolset that `make_options` returns holds the session's provenance state and an in-memory `MemoryStore`. A host with durable memory constructs the toolset itself:

```python
ShoppingToolset(memory_store=...)
```

She then builds the options the way the package's `agent.py` does.